A Claude user who no longer wants to enter a texted code at sign-in can remove the requirement without being logged out. This takes two clicks on "Turn off": one beside Turn off two-step verification, in the Two-step verification section of Settings > Account at claude.ai in a web browser, and one in the confirmation dialog that follows. It has to be done shortly after signing in. The message "Two-step verification is off" shows that two-step verification by text message has been disabled.